CONTEXTUAL is the name that the discover-brand skill in Tribe AI's Brand Voice plugin gives to background information that informs a brand but does not define it directly. Sources in this category carry a trust weight of 0.3. Typical signals are design files without explicit brand guidelines, competitor analysis documents, industry reports and product documentation. A Figma component library that is visual only is one of the listed examples.